The test harness for a Claude-powered museum audio-guide writer saves only the generated text of each script. When the curator asks what a full test run cost, the developer has no answer, and he can't tell whether several oddly short scripts were cut off.

An eval runner, the script that sends each test input through the app, should record three fields for every case: `model`, `usage` and `stop_reason`. Without them, the eval report cannot derive cost or flag truncation, which are exactly his two open questions.

He changes the runner so that each case stores those three values next to the output text. If the app's entry point is a streaming wrapper that hides them, a small additive change to its final event makes them available to the runner.